**Do the MCP tool permissions I configure for our 3P Claude Desktop cover servers that come from plugins users install, even local ones? And a few tool names have dots in them.**

Yes on both counts, as of Claude Desktop v2.110.0 (2026-09-15). In third-party (3P) deployments, that release made entries in `managedMcpServers` and `orgPluginSettings` apply to MCP servers from any installed plugin, including servers that run locally. It also made permission rules apply to tools whose names contain characters such as dots or spaces. If you concluded on an earlier version that your rules missed plugin servers or such tool names, test again on v2.110.0 or later.